While reviewing a pull request, a senior iOS engineer at a fitness company sees that a teammate copied error-handling code from an older Zoom Contact Center sample. He wonders whether that code is still the right model.

He has reason to check. The contact-center samples validation in the Zoom plugin for Claude, a partner-built plugin in anthropics/knowledge-work-plugins, notes that a deprecated iOS error callback for the Zoom Contact Center SDK still appears in older samples and docs. Finding the callback in a sample therefore doesn't show that it is current.

The same reference says how to settle such a conflict. The engineer looks first at current official docs, then at the current platform API reference, then at the latest shipped SDK headers/binaries. Samples come last, so the older sample doesn't decide the matter.